**Q: I'm an Owner of two GitHub orgs and publish MCP servers for both. I figured one fine-grained token with the Members permission would cover them. Will it?**

It won't. A fine-grained GitHub Personal Access Token is bound to a single resource owner, so it can see only the organization it was created for. When you log in with `mcp-publisher login github --token <YOUR_TOKEN>`, the official MCP Registry (in preview) uses the token to read your organization role before granting `io.github.<orgname>/*`. A fine-grained token made for the first organization cannot see the second, so it can't show that you are an Owner there.

To publish under an organization's namespace with a fine-grained token, create the token for that organization and grant it Organization permissions → Members → Read-only.